**Timeline: the fictional incident thread INC-2010 in Anthropic's On-Call Kit**

On-Call Kit (GitHub repository `anthropics/oncall-kit`) puts Claude in a team's incident channel. It is a reference implementation that is not maintained and does not accept contributions. Among its test fixtures is `test-fixtures/corpus/threads/INC-2010.md`, a short incident-channel thread whose heading marks it "FICTIONAL — test fixture". The incident and its responder, Priya Shah, are made up. The thread is dated 2026-06-22 and runs in this order.

1. **Alert, 08:31.** An account called alerts-bot posts that `ci-flaky-test` is firing and points to #ci-alerts. Priya Shah answers "on it."
2. **Scoping.** She compares the failure rate by pipeline over six hours with the previous day, using this query:

   ```
   sum(ci.test.failures) by (pipeline)
   ```

3. **Timeline check.** She looks at the releases feed and at merges to `ci/` paths in the last two hours.
4. **Log reading.** She pulls one full failure log from the log store and describes "reading it honestly, not just the summary."
5. **Root cause.** Her finding is a flaky auth test, with the issuer sandbox slow.
6. **Fix.** The remedy she records is "skip with expiry."
7. **Resolution, marked +15m.** She reports that metrics are back to baseline and resolves the incident.

Apart from the opening alert from alerts-bot, every message comes from the one fictional responder; Claude posts nothing in this thread. The cause and the fix appear only after the three investigative steps, and the incident is closed only after the metrics have recovered.